**Guideline 1 of the route prompts in "Basic workflows"**

Guideline 1 in each route prompt of the Claude Cookbook recipe "Basic workflows" (December 19, 2024) sets the words that a reply must open with. A route prompt is the team-specific instruction chosen for a support ticket in the recipe's Python routing example, which is sample code rather than production code. The four first guidelines read:

```
1. Always start with "Billing Support Response:"
1. Always start with "Technical Support Response:"
1. Always start with "Account Support Response:"
1. Always start with "Product Support Response:"
```

They belong to the "billing", "technical", "account" and "product" routes, in that order.